Showing a pipeline in an interactive HTML playground, for instance a data transformation running source → filter → map → aggregate → output, calls for a flow diagram as the preview. Positioned divs and arrow connectors make up the diagram, and either a horizontal or a vertical direction is acceptable. This guidance for pipeline-style playgrounds is found in the data-explorer template, one of the templates in the Playground plugin for Claude Code.